**Q:** Can I look at the final confirm results for my Claude cost search first and then decide what thresholds are reasonable? Cheaper with similar quality seems like enough.

**A:** Set the thresholds before the run fires, and use three gates, all of which must pass. The quality band requires the held-out score to fall within a named band of the incumbent configuration. The cost margin requires being strictly cheaper beyond a registered margin, at a stated pricing basis. Mechanism requires that the effect you predicted appears in the measurements; an edit meant to remove duplicate lookups should show fewer tool calls. Your "cheaper with similar quality" test omits that third gate, and a cost win with the wrong mechanism is a rejection.